Sam, an operations analyst, keeps three things scattered across his laptop: written steps for the weekly inventory check, a lookup table of product codes, and a notion that the cleanup should be automated somehow. He wants Claude to have them together.

A Claude skill bundles those three types of content: instructions, reference materials, and scripts. An example skill folder looks like this:

```
my-skill-name/
  SKILL.md
  scripts/
  references/
  assets/
```

`SKILL.md` carries the instructions that explain the process, and every skill needs one. Reference materials and assets are actual files that Claude refers to or uses in its output. Scripts are executable code files that Claude can run. Knowing the three components helps Sam say what he needs when he creates the skill through conversation with Claude: here are my steps, here is my table, and this cleanup must run consistently.